**Can my scheduled task remember that I approved an MCP tool?**

I run a morning task in Claude Desktop on 3P and would love not to approve the same tool every single day.

**Answer:** It can, if the tool has no entry in `toolPolicy`, the per-tool permissions that your administrator sets for an MCP server. On a scheduled task, the approval prompt for such a tool can offer a standing approval. The label is **Allow for all scheduled runs** in the Claude tab and **Always allow** in the Code tab. Choose it, and later runs of that task use the tool without asking.

Your administrator's settings determine whether you see the option. With `mcpScheduledTaskApprovalLifetimeDays` unset, it appears only while `mcpPersistentAlwaysAllowEnabled` is `true`. At `0` it's never offered, and `1` to `3650` makes the approval expire after that many days.